**The single-agent-loop skill: purpose and steps**

The single-agent-loop skill is defined in `skill/SKILL.md` of Anthropic's GitHub repository anthropics/single-agent-loop-kit, a reference implementation that is not maintained. It starts from a codebase in which a router or orchestrator hands work to specialist subagents, and it moves that codebase in stages toward one agent loop that loads skills and tools on demand. It is meant for requests to audit subagents, to decide which ones to fold, merge, keep or call as tools, to fold a subagent into a skill, or to check whether a fold held up. Folding means turning a subagent into a skill and tools in the main agent.

Measurement governs the method. Each change is scored on the same eval before and after, and a subagent is removed only when the numbers show that its replacement holds. Keeping a subagent counts as a fine outcome, since the aim is a system backed by evidence and not the smallest possible number of agents.

The work is divided into six steps, each with its own file and finish line:

| Step | File | Done when |
| --- | --- | --- |
| 0. Audit | `steps/00-audit.md` | The person has seen the inventory and agreed the verdicts |
| 1. Baseline | `steps/01-baseline.md` | The current system has a score the person trusts |
| 2. Merge | `steps/02-merge.md` | One pair is merged and compared |
| 3. Fold | `steps/03-fold.md` | One subagent is folded and compared |
| 4. Keep as a tool | `steps/04-as-tool.md` | One kept subagent is called as a tool and compared |
| 5. Upkeep | `steps/05-upkeep.md` | The prompt, skills and ownership rules are tidy |

Steps 2 to 4 repeat once for each row of the plan. The skill instructs Claude to read only the file for the step it is currently on.